# Worked example: finding which model uses the tokens in a Claude Agent SDK app

A developer has a TypeScript agent that runs Opus as the main agent and Haiku for its subagents, and wants to know how tokens and estimated cost divide between them. The result message's `usage` field cannot answer this, since it counts only the top-level loop. The right tool is `modelUsage`, a map on the result message from each model's name to its token counts and cost, subagent requests included. Python exposes it as `ResultMessage.model_usage`.

```typescript
import { query } from "@anthropic-ai/claude-agent-sdk";

try {
  for await (const message of query({ prompt: "Summarize this project" })) {
    if (message.type !== "result") continue;

    for (const [modelName, usage] of Object.entries(message.modelUsage)) {
      console.log(`${modelName}: $${usage.costUSD.toFixed(4)}`);
      console.log(`  Input tokens: ${usage.inputTokens}`);
      console.log(`  Output tokens: ${usage.outputTokens}`);
      console.log(`  Cache read: ${usage.cacheReadInputTokens}`);
      console.log(`  Cache creation: ${usage.cacheCreationInputTokens}`);
    }
  }
} catch (error) {
  console.error(`Session ended with an error: ${error}`);
}
```

For every result, the inner loop prints one block per model: a dollar figure followed by input, output, cache read and cache creation counts.

The dollar figure needs careful reading. `costUSD` is estimated on the client and is not authoritative billing data, so it suits development insight and approximate budgeting, and it should not be used to bill end users or trigger financial decisions.

To learn how a model was priced, the developer checks `costBasis` on the same entry, which is available with Claude Code v2.1.246 or later. It names the price table applied to that model's latest request. The value `list` means list price, `managed` means a `modelPricing` table, and `unknown` means that neither table matched the model ID.